**How to Prepare API Requests for Claude Opus 5.5**

Anthropic's Claude Opus 5.5 has rules for thinking, tool selection and computer use that existing requests may not follow. These steps cover them.

1. **Confirm the platform.** Claude Opus 5.5 runs on the Claude API, Amazon Bedrock, Claude Platform on AWS, Google Cloud and Microsoft Foundry. Note which one the application uses, since step 4 depends on it.

2. **Remove the `thinking` field.** Adaptive thinking, the model's reasoning mode, is always on in Claude Opus 5.5 and can't be turned off. Leave `thinking` out of the request, and control how deeply the model thinks with `effort`.

3. **Check every `tool_choice` setting.** This setting governs how the model selects among the tools it is given. On Claude Opus 5.5, the types `any` and `tool` return a 400 error. Change them to `auto` and pair that with strict tool use.

4. **Set the computer use toolset where it is required.** Computer use is the capability that lets Claude operate a computer. On the Claude API and Google Cloud, it needs the `computer_toolset_20260801` toolset when the model is Claude Opus 5.5.

5. **Review size assumptions.** Claude Opus 5.5 has a context window of 1M tokens by default and allows at most 128K output tokens. Compare any limits written into the application with those two figures.